Whether a developer reaches Claude through Microsoft Foundry, Claude Models on Google Cloud (Google managed or Anthropic managed), Claude Platform on AWS, Amazon Bedrock including bedrock-runtime, or the Claude API itself, a supported model can be asked to skip reasoning before it answers. Each of these platforms lists the capability as stable. Zero data retention eligibility extends to it, subject to restrictions for Covered Models. The capability is called turning off thinking and is set with `thinking.type`.